A game studio is about to install a Claude Enterprise MCP tunnel so that Claude can query its build dashboard. On the locked-down build machine, the release check with cosign, the tool used to verify the tunnel's chart and images, prints `tuf refresh failed`. A teammate suggests skipping the check and installing anyway.

That shortcut is ruled out: a chart or image that fails release verification must not be installed or run.

This particular error has two fixes. The studio can allow the build machine's connection to `tuf-repo-cdn.sigstore.dev`, or it can verify from another machine. Either way, the install waits until the chart or image passes verification.